**Seventeen against seven on Microsoft Foundry**

Seventeen and seven are the model counts for adaptive thinking (Claude choosing, request by request, whether and how long to think) via the Messages API on Microsoft Foundry's two hosting options. No model in the smaller group is missing from the bigger group, so support checked on the short list carries over to the long one, though not the other way around. The list of 17 belongs to Microsoft Foundry (hosted on Anthropic), and the list of 7 belongs to Microsoft Foundry (hosted on Azure).